When Andrés got a new laptop, he copied Claude Desktop's application-data directory from the old one and added it as a folder in step 2 of the **Import from Claude** wizard in Claude Desktop on third-party (3P). His Code sessions never arrived, and neither did his attached files or memory.

An added folder carries only part of the data. From it, the wizard imports sessions, their output files, and project names, and nothing else. When the only thing copied from another device is the application-data directory, that device's Code sessions aren't imported either. To move Code sessions, attached files, memory, project files, and the rest of his data, Andrés should go back to the old laptop and export his data on that device instead of copying the directory.